**Is there a flag in the Claude response telling me a message thread turn was saved? I'd only keep a local backup when it wasn't.**

No response says whether the API stored that turn, so a selective backup can't work. With message threads (Messages API beta, header `message-threads-2026-08-12`), your application stays the source of truth. Keep every message yourself, including Claude's replies, even though continue requests don't resend them.

You find out about a missing turn only later, when a continue request returns a 404 with `thread_not_found`. Recovery means sending the full conversation from your copy in a new create request with `system` and `tools`. Build that replay path from the start rather than adding it after the first failure, since there is also no API to read a thread back.